`ANTHROPIC_BASE_URL`, when exported with a gateway address in the shell that dispatches Claude Code background sessions, began reaching those sessions in v2.1.203. Two conditions apply: the sessions are dispatched from that shell into the same directory, and the supervisor (the process that manages background sessions) shares that gateway environment. Previously the URL was dropped while the API key exported alongside it was kept. The release also began applying the dispatching shell's `PATH` to each session's worker. These sessions belong to agent view, which is in research preview.